The `messages` field of a Claude Messages API request body is an array, and in Anthropic's basic cURL example it holds a single object with a `role` of `"user"` and a `content` value written as a plain string. Two more fields complete that body: `model`, set to `"claude-opus-5-6"`, and `max_tokens`, set to `16000`.

```json
{
  "model": "claude-opus-5-6",
  "max_tokens": 16000,
  "messages": [
    {"role": "user", "content": "What is the capital of France?"}
  ]
}
```